The `tool_choice` parameter accepts four values in the Claude API, each setting when Claude uses tools. With `auto`, the default, Claude decides. With `any`, at least one tool must be used. With `tool`, the tool given in `name` must be used. With `none`, tools cannot be used. The `any` and `tool` values return a 400 on Claude Fable 5.1 and 5.2, Claude Mythos 5.1 and 5.2, Claude Opus 5.5 and 5.6, and Claude Sonnet 5.5 and 5.6.

```json
{"type": "auto"}
{"type": "any"}
{"type": "tool", "name": "send_email"}
{"type": "none"}
```